**Going back to the first model brings the refusals back**

Suppose `claude-fable-5-2` declines a turn on the Claude API, a retry on a second model answers it, and the application then sends the next message to `claude-fable-5-2` with the full history. That message is refused as well, and so are the ones after it. The cause is the declined turn, which is still part of the conversation. Staying with the model that answered the retry avoids the problem. The alternatives are rewording the declined turn or deleting it.